**Q: I added a server to `.mcp.json` with only a `url`, figuring Claude Code would work out that it's remote. It never loads. Why?**

Claude Code doesn't infer the transport from the URL. A JSON entry for an MCP (Model Context Protocol) server with no `type` is read as a stdio server, the kind that runs as a local process, so a `url` without a `type` is a configuration error. Claude Code skips the server and reports:

```
MCP server "<name>" has a "url" but no "type"; add "type": "http" (or "sse" / "ws") to this entry
```

Fix it by adding the transport to the entry. For a remote HTTP server, that means `"type": "http"`, and `"type": "streamable-http"` is accepted as an alias.